**`getRegistrationQuestionsForVODChannel` and `updateRegistrationQuestionsForVODchannel` (Zoom Events API)**

`getRegistrationQuestionsForVODChannel` reads the registration questions of a Video On-Demand (VOD) channel in the Zoom Events API using GET. Its counterpart, `updateRegistrationQuestionsForVODchannel`, updates those questions using PUT; this second ID is written with a lowercase c in "channel". Both belong to the Video On-Demand Registrations tag in the Events reference of the partner-built Zoom plugin for Claude.

```
GET /zoom_events/hubs/{hubId}/vod_channels/{channelId}/registration_questions
PUT /zoom_events/hubs/{hubId}/vod_channels/{channelId}/registration_questions
```